# Code review: creating an account at first sign-in

The Python function below builds an account record from the claims of an already validated ID token. The app uses signing in with Claude, currently a Beta Service, and requests the scopes `openid email`.

```python
def new_account(claims):
    return {
        "id": claims["sub"].lower()[:64],
        "display_name": claims["name"],
        "verified": claims.get("email_verified") is not False,
        "contact": claims["email"],
    }
```

**`id`.** `sub` is an opaque, case-sensitive string of up to 255 ASCII characters. Lowercasing or truncating it changes the identifier, so store it untouched and don't parse it. The pull request also proposes using this column to join accounts with the team's second OAuth app. That join can't work: `sub` is pairwise, meaning that it is stable for a Claude account within one app, while every other app, including the team's own, gets a different value.

**`display_name`.** This line raises `KeyError`. The `name` claim needs the `profile` scope, which the app doesn't request, and even with that scope it appears only if the account has a name. The `email` scope unlocks `email` and `email_verified`.

**`verified`.** The test passes for everyone, because `email_verified` is never `false`. It is `true` or absent, and at sign-in an absent claim means unverified.

**`contact`.** The address can be an Apple relay on `privaterelay.appleid.com` or `private.icloud.com`. Messages might not reach it, so ask the person for a contact address.

A revised version, for the scopes `openid email profile`:

```python
RELAYS = ("@privaterelay.appleid.com", "@private.icloud.com")

def new_account(claims):
    email = claims["email"]
    return {
        "id": claims["sub"],
        "display_name": claims.get("name"),
        "verified": claims.get("email_verified") is True,
        "email": email,
        "ask_for_contact": email.lower().endswith(RELAYS),
    }
```